# Questions about connector auth counts that do not reconcile

These answers concern Get Connector Usage (`GET /v1/organizations/analytics/connectors`), a beta Claude API analytics endpoint for Claude Enterprise organizations that requires the `read:analytics` scope.

**Why don't the managed and individual counts add up to `distinct_user_count`?**
They were never meant to. `distinct_user_count` covers all distinct users of the connector on the requested day, or an exact distinct count recomputed over the window in date-range mode. `managed_auth_distinct_user_count` (Enterprise Managed Auth, the organization-managed credential) and `individual_auth_distinct_user_count` (a user's own credential) are independent. A member who used both credential types that day appears in both, and a member whose requests used no stored credential appears in neither.

**One row shows 0 and another shows null. Is there a difference?**
Yes. A 0 appears only when credentialed requests or mint events were observed and attributed, in which case both fields populate and an empty bucket reads 0. Null means no value is stated: managed-auth reporting is not enabled for the organization, the value cannot be attributed to the row, no such requests or events were seen that day, or the day is before 2026-07-01. Earlier days have no backfill.

**What is a mint event?**
It is the provisioning of a managed credential for a user's use of a connector.

**Why can the auth fields be populated with `group_by[]=user_id` but null with `group_by[]=product`?**
Mint events carry user attribution and no surface attribution. On `user_id` and `rbac_group_id` cuts they count as observed auth activity for the user the credential was provisioned for. On a cut that references `product`, whether as a group or a filter, they never count, so a day with mint events and no credentialed requests has nothing observed on that cut.